**Now that a company has linked to us, I assume its employees' individual profile IDs are retired and everything uses the company profile. Right?**

Not everything. Under Linked billing (beta on the Claude API), the linked customer profile's ID is needed on requests that the customer's Claude organization pays for. When you cover a request yourself, you can go on sending the person's own user profile ID. Leave `billing_policy` out, or set its `bill_to` to `"self"`, which needs the `user-profiles-billing-2026-10-01` beta header. In the Python SDK, without `billing_policy`:

```python
message = client.messages.create(
    model="claude-opus-5-6",
    max_tokens=1024,
    messages=[{"role": "user", "content": "Hello, Claude"}],
    user_profile_id="uprof_01HV9Z",  # the person's own profile
)
```

One exception: if Anthropic has limited your organization to billing customers, the Claude API refuses requests that you pay for with `linked_billing_required`.